The sandboxes behind a 3D-printing service's design agents have network rules that permit only one package mirror. Even so, an agent quoted a filament maker's web page in its reply, and the developer suspects a hole in the firewall.

The likelier explanation is the web tools. On self-hosted Claude Managed Agents, `web_search` and `web_fetch` run outside the sandboxes: the inference provider performs each search and each fetch, so a sandbox's network rules don't apply to them. Tightening those rules further would not change what the tools can read.

The controls that do apply are each agent's own web search and web fetch restrictions and the server-wide settings. The developer can add `web_tools.allowed_domains` to confine agents to listed domains and their subdomains, or `web_tools.blocked_domains` to block some, but not both, and then apply the change. Search queries reach the search service in either case.